In Bash, `az keyvault key create` produces the Azure Key Vault key for Claude's customer-managed encryption keys (CMEK):

```bash
az keyvault key create \
  --vault-name <your-vault-name> \
  --name <your-key-name> \
  --kty oct-HSM --size 256 \
  --ops wrapKey unwrapKey \
  --tags anthropic-org-<ORGANIZATION_UUID>=true
```

The result is an AES key, which needs a Premium vault, that is limited to wrapping and unwrapping and carries the organization tag. `<ORGANIZATION_UUID>` is your Anthropic organization ID in lowercase, without the `org_` prefix. For an RSA key, replace `--kty oct-HSM --size 256` with `--kty RSA-HSM --size 3072` in a Premium vault or `--kty RSA --size 3072` in any vault.